Content that Claude pulled from Outlook, SharePoint, OneDrive or Teams can persist after a response, in the tool call results kept with a stored chat. A file Claude saved as a copy outside Microsoft 365, a capability rolling out gradually and not offered to every organization, also remains. Apart from those, retrieval happens only while a query is active, and the per-request data flow is cleared once the answer returns. That is the data flow of Claude's Microsoft 365 connector for work or school accounts.